**Prefilled responses on the Claude API: where support ends**

A prefilled response is a partial assistant message that a developer supplies so that Claude continues writing from it. Starting with Claude 4.6 models and Claude Mythos Preview, the Claude API no longer supports a prefill on the last assistant turn. A request that sends one to these models fails with a 400 error.

The change has clear limits. Earlier Claude models still accept prefills, and assistant messages placed elsewhere in a conversation are unaffected on any model. The technique was retired because model intelligence and instruction following have advanced to the point where most of its uses no longer need it.

Two former uses show how plain instructions take over. Developers once prefilled a reply to force a format such as JSON or YAML. On Claude 4.6 and later models, the first thing to try is asking for the structure, because these newer models can reliably match complex schemas when told to, especially when the application retries. The structured outputs feature is the purpose-built option: it is designed specifically to make Claude's responses follow a given schema.

Developers also used prefills to steer Claude around unnecessary refusals. Claude 4.6 and later models are much better at refusing appropriately, so a clearly written `user` message with no prefill should be sufficient.